**From current speed to next step: reading a latency write-up**

Someone reviewing latency work on a Claude API application first learns how fast it is today, either from logs or through the statement "not measured yet". The results follow, then the assumptions behind them. After that come an account of where the time goes, the options tried and what happened with each, and finally what remains along with the next step. This sequence is the skeleton of the latency optimization report.